Two MCP servers used by the agents of a self-hosted Claude Managed Agents deployment call for two separate realms in Keycloak, and a second deployment likewise needs a realm of its own. The reason is that `resource` goes unchecked in workload authorization grants, so servers that share a realm are exposed: one of them can get a token that the other accepts. The required arrangement is a dedicated realm, limited to one deployment's agents and one MCP server with one tenant.